**A Claude course for life scientists new to AI**

A bench, computational or clinical life scientist who has never worked with AI can learn through short lessons of 2 to 7 minutes, most of them practical exercises done in Claude. The full program runs to 40 lessons and around 3 hours, and finishing it does not earn a completion badge. Claude Academy offers it, in beta, under the title AI Fluency for Scientists.